# A skeptic's objections to the model × effort walk, with replies

The method under attack cuts a Claude app's cost by probing cells (one model tier at one effort level) against an eval. The incumbent is the latest promoted cell that cleared the quality floor, at cost c*.

**"You skip medium and high effort as soon as low passes. Quality isn't monotonic in effort, so you're guessing."**
No quality guess is involved. Each higher-effort cell of that tier costs more than the one that passed, so it loses to the incumbent whether it clears the floor or not. Non-monotonic behavior cannot change that.

**"Then you trust effort blindly after a fail."**
The opposite holds. A fail at tier k and effort e raises effort on tier k and presumes, by tier monotonicity, that lower tiers fail at e as well. Once there is an incumbent, the walk goes right one or two notches at most, and only into cells projected under c*, because the link between effort and quality is too weakly monotone to pursue.

**"A smaller model working hard might beat a smarter one barely trying."**
It might, and overlap probes test that. When tier k fails and then passes, cells of tier k-1 that project under c* remain eligible. The walk has no other branch.

**"Just require the baseline's average score."**
A mean read after the fact is never the floor. The floor is registered before round 1 with its rationale, for instance at the baseline's best repeat. One measured migration put it above the baseline mean deliberately: a single-repeat score at or just under that mean is as likely to be below baseline as at it, so it is no evidence of parity.